An indie game studio maintains four copies of its player-help bot, one each for English, Korean, Brazilian Portuguese and Simplified Chinese. Every patch means four edits, and the copies keep drifting apart.

One customer support chatbot built on Claude can serve players in many languages, so the four can merge. Players already choose a language in the game's settings. The studio should interpolate that choice into the system prompt rather than rely on Claude to infer it from a message. This Python example uses the Messages API and Claude Haiku 5.5:

```python
import anthropic

client = anthropic.Anthropic()
language = "Korean"  # from the player's settings

message = client.messages.create(
    model="claude-haiku-5-5",
    max_tokens=1024,
    system=f"You help players of our game. Always respond in {language}, regardless of the language the user writes in.",
    messages=[{"role": "user", "content": "My save file won't load."}],
)

print(message.content)
```

Performance varies by language, so the merged bot needs testing in all four.